**From playbook to redlined memo**

A review memo with redlines, saved per house style, is the end product of a five-step workflow for Data Processing Agreements in the claude-for-legal repository from Anthropic. Getting there starts with the playbook in `~/.claude/plugins/config/claude-for-legal/privacy-legal/CLAUDE.md`; unfilled placeholders in it halt the work and prompt setup. Next comes obtaining the agreement and deciding whether the organization is processor or controller, then a term-by-term comparison with the matching playbook row, then a consistency check against the privacy policy. This sequence is the workflow of the privacy-legal plugin's `dpa-review` skill.